When a GitHub organization you expected is missing while you link GitHub for Claude Tag, look beneath the table on the Git providers page of Claude's Organization settings. A note there may count hidden organizations, and the cause in that case is GitHub's single sign-on (SSO). The fix happens on GitHub: authorize the Claude app for the affected organizations so they get listed.